Being on time doesn't depend on how quickly Anthropic picks up your answer. In Enterprise Frontier Safeguards (beta), Anthropic reads the Case bucket's `review-responses/` prefix on a schedule, so a file written close to the deadline might not be read until the deadline has gone by. That file is still accepted, on two conditions: it meets the validity rules, and your team wrote it within the 7 calendar days allowed. This is how timing works for the Safety Case response file, the JSON file that tells Anthropic what your investigation found.